# Questions and Answers: How a RAG System for Claude Measures Similarity

**How does a vector database decide which chunk matches a question?**
In retrieval-augmented generation (RAG), both document chunks and the user's query become embeddings, which are vectors of numbers. The database compares them with cosine similarity, the cosine of the angle between two vectors, calculated with the dot product formula:

```
cos(a) = (A · B) / (||A|| · ||B||)
```

**What do the scores mean?**
They run from -1 to 1. Close to 1 is very similar, close to 0 is perpendicular and therefore unrelated, and close to -1 is completely opposite.

**What is cosine distance?**
It is 1 minus cosine similarity, and the term appears often in vector database documentation. Its direction is reversed: near 0 signals high similarity, and the larger the number, the less alike the vectors are.

**Is there a simple way to picture embeddings?**
Claude Academy's RAG walkthrough imagines a model that outputs just two numbers. The first rates how medical a text is, and the second rates how much it is about software engineering. A medical research chunk receives [0.97, 0.34] and a software engineering chunk receives [0.30, 0.97].

**Why do those chunks score in the other field at all?**
Individual words carry connotations across fields. The medical chunk mentions a "bug", which suggests software. The software chunk mentions "infection vectors", which suggests medicine.

**Which chunk wins for a question about what the software engineering department did this year?**
The software engineering chunk. Its cosine similarity with the question is 0.983, compared with 0.398 for the medical research chunk, so the vector database returns it for use in Claude's prompt.